**Self-check: six questions on applying for Enterprise Frontier Safeguards**

Enterprise Frontier Safeguards (EFS) is in beta. Covered Models are the models that require data retention, and Legacy ZDR is Legacy zero data retention.

**1. Where does a Claude Platform administrator apply?**
At https://portal.anthropic.com/programs/efs-application, in the Verification Portal, signed in with a Console account. Someone creating an account selects **Company or organization**. The administrator then selects the applying organization and clicks **Start application**.

**2. The portal shows Accept terms and no application. Why?**
The company is already eligible and can go to Finish setup; **Set up organizations** there signals the same. After a submission, **In review** should appear. A not-eligible-yet message instead means that nothing was sent and no decision follows.

**3. Does the data retention exemption give an organization Legacy ZDR?**
No. It lets an internal-use organization that already has Legacy ZDR, with HIPAA readiness off, use supported Covered Models under it. From this application, it excludes Cyber Verification Program requests.

**4. Can Covered Models be used before the decision?**
Without an existing exemption, only with data retention. Under Legacy ZDR, a workspace can have 30-day retention, where Anthropic retains prompts and responses, and it persists after approval until changed on the Console's Data retention page.

**5. Who can get that Legacy ZDR access for an external product without separate terms?**
Only a company with no promptable offering (a product whose outside users prompt the model for open-ended responses), by asking its account team or support. The other route is the separate terms, offered after approval once an organization is set to **Customer use**; promptable offerings give access only to eligible customers.

**6. A government agency is asked for a business check. What comes first?**
Asking its account team or Anthropic support.